Suppose your team runs several agents and wants only some of them checked for risky sessions. With self-hosted Claude Managed Agents, you make that choice in the console on your own server, at the time you switch the checking on. If you don't have the self-hosted product yet, your Anthropic account team is where the request for access goes. The feature that does the checking is named risk detection.